Setup instructions for offering Enterprise Frontier Safeguards (EFS) to customers, a beta feature for companies that serve Claude, fall into four sets:

- Claude Platform uses the main setup steps.
- Amazon Bedrock has a guide of its own, "Offer Enterprise Frontier Safeguards on Amazon Bedrock".
- Claude Models on Google Cloud (Google managed) uses the Google Cloud setup steps for platforms.
- Claude Platform on AWS and Claude Models on Google Cloud (Anthropic managed) both use "Setup on other platforms".